**My agent moves from a research phase to a writing phase with a different `system` prompt. How do I switch without wrecking thinking kept after compaction?**

Make the phase boundary a full compaction. Compact the whole conversation so that no turns are kept after the compaction block, then send the new `system` (or `tools`) on the next request. With no kept turns, there's no kept thinking to invalidate. If you switch while turns are still kept, the Claude API accepts the block, just as it does with different `tools` or another model that supports on-demand compaction, but the change can invalidate the thinking in those turns. Acceptance of the block therefore tells you nothing about the thinking. This applies to preserved-thinking models such as `claude-sonnet-5-6` in the compaction beta, header `compact-2026-09-04`.